Idiolect, the Claude marketplace plugin that writes in a user's captured voice, scores each draft or rewrite it returns. The score uses LUAR, which the Idiolect listing describes as a validated voice-fidelity metric, meaning a measure of how closely text matches the user's voice. The listing's stated reason is that "the match is measured, not guessed."